A small team runs a recipe-planning agent on the Claude API that sometimes makes many tool calls without a word to the cook. They have decided to nudge it when it goes silent and need starting values: how long to wait, how often to ask, and what to say.

Anthropic's Python example for reminding a quiet agent, which uses `claude-opus-5-6`, supplies all three:

```python
REMINDER = (
    "The user hasn't heard from you in a while: "
    "say in a few words what you're doing, then continue."
)
QUIET_LIMIT = 5
MAX_REMINDERS = 3
```

`QUIET_LIMIT` is the number of consecutive steps showing the user nothing before a reminder goes out. `MAX_REMINDERS` stops the nudging after three if the turn stays quiet. The text is sent as a turn-scoped system message, an instruction with `"clear_at": "next_user_message"` that lasts until the next user message. The pattern is in beta and uses `thinking-display-updates-2026-08-18` and `mid-conversation-system-clear-at-2026-08-21`.